Kenji's Model Context Protocol (MCP) server exposes a marketing folder holding PNG banners, text briefs and spreadsheets under a single address pattern. Most files are images, so he labelled the pattern `image/png` and figured that was close enough.

It isn't. In MCP schema version 2026-07-28, the optional `mimeType` field of a `ResourceTemplate` gives the MIME type for all resources that match the template. It should only be included if every matching resource has the same type. Kenji's folder is mixed, so he should omit the field:

```json
{
  "uriTemplate": "file:///{path}",
  "name": "marketing-assets"
}
```

The template is still complete, because only `name` and `uriTemplate` are required. A template that matched nothing but PNG banners could correctly carry `"mimeType": "image/png"`.